Where a workload runs determines which identity token it can bring to the Claude API. On AKS it can use Entra Workload ID, while Managed Identity through IMDS (Azure Instance Metadata Service) is the other Microsoft Entra ID path. A cluster you operate yourself, including one on-premise, supplies projected service-account tokens. AWS gives a choice between a projected service-account token on EKS and a web identity token from STS. All of these are token sources for Workload Identity Federation.